**Q: I left a self-paced `/loop` running in a Claude Code background session. The session restarted, and now the loop is doing nothing. Won't the missed run catch up?**

No, a missed wakeup doesn't fire late. The loop stops when the session's process ends while the loop is waiting for its next wakeup, and that wakeup comes due before the session's next process starts. A notice reports how overdue it was, such as "This session restarted 12m after its next /loop wakeup was due." Before v2.1.295, the loop stopped without any notice.

To continue, reply to the session with something like `keep the loop running`. Claude reads the notice along with your reply and can schedule the next wakeup. If you're finished with the loop, do nothing.